How long should a client hold off when a project delete returns 429? No less than the number of seconds the response specifies, and with added backoff if the 429 keeps recurring. This applies to Claude Enterprise organizations calling the Compliance API's Delete project endpoint on a project in claude.ai's new projects experience, provided the response lacks an `x-should-retry: false` header. The value to read for the minimum wait is `retry-after`.